Every month, new hires at a property management company sign up for Claude on their own with their work email, and office administrator Helen has to chase them afterward to join the company's Claude Enterprise workspace. She keeps a reminder in the onboarding checklist, which people often skip.

Domain capture removes the chase. It is the organization-level setting behind domain claiming, available on Enterprise plans only, and it enforces that no non-Enterprise accounts can exist on the verified domain. After it is enabled, new accounts created on the domain go directly through single sign-on (SSO) and the Enterprise workspace. No personal account is created.

An admin turns it on under Organization settings > Organization and access > Security with the "Migrate accounts using your domain" toggle. Doing so can't be reversed and also starts the 30-day migration of existing personal accounts, so the prerequisites, including enforced SSO, must be in place first.